An operator at a print shop presses "pause" three times, hoping to add a tool to the agent that is preparing a batch of poster layouts. Each press quiets the conversation, and each attempt to change the tools is rejected with a 400.

The pause button sends an interrupt, and in Claude Managed Agents (beta) an interrupt does not end a workflow run. While any run is open, running or paused, the agent update keeps failing even though the session is `idle`. There are two ways past the block. The app can send a `user.message` that asks the agent to stop its runs, which suits an urgent change. Or it can wait until every run has ended on its own, which lets the layouts finish. With no run open and the session `idle`, the update to `tools` or `mcp_servers` can be sent.